A translation agency's agent works across websites in many scripts, and its approval box shows raw page text that project managers cannot vouch for. The developer has started a list of characters to strip.

A list is unnecessary. With the browser toolset (beta in the Claude Python and TypeScript SDKs, supporting models such as `claude-opus-4-8`), the page URL and call input shown by a `confirm` approval callable can contain text from the page. Every character outside printable ASCII should be escaped before display, and JSON serialization does most of the work. Python needs one call:

```python
import json

def shown(value: object) -> str:
    return json.dumps(value, ensure_ascii=True, indent=2)
```

The TypeScript version adds a replacement step that keeps newlines and writes other characters as `\u` escapes:

```typescript
const shown = (value: unknown): string =>
  JSON.stringify(value, null, 2).replace(
    /[^\n\x20-\x7e]/g,
    (match) => `\\u${match.charCodeAt(0).toString(16).padStart(4, "0")}`
  );
```

Apply `shown` to both values.